**Shouldn't `stop_reason` or some status field tell me that a server-side call in a Claude response hasn't executed yet?**

Nothing in a Messages API response states it directly. A server tool call can be left waiting when Claude calls it in parallel with a client tool (one your code runs), and the stop reason is then just `tool_use`. The sole sign is an absence: a `server_tool_use` or `mcp_tool_use` block that has no result block.

To check, match ids. Once a server tool has run, its result block, for instance `web_search_tool_result`, holds the call's `id` in `tool_use_id`. A call whose `id` no result block carries is still waiting. Programmatic tool calling reads differently: an unanswered `code_execution` call there is code that has started and paused.